Thinking is a stable Claude Platform feature in which Claude reasons before it answers. It is eligible for zero data retention (ZDR), with the caveat that restrictions apply to Covered Models. Its status is stable on the Claude API, Amazon Bedrock, Amazon Bedrock (bedrock-runtime), Claude Platform on AWS, Claude Models on Google Cloud (Anthropic managed), Claude Models on Google Cloud (Google managed), and Microsoft Foundry.